Scanners at a museum's archive label each export with a serial number, so the cataloguing agent receives three files whose names say nothing about donors, loans or locations. The Java developer on the project also wonders whether every attachment needs a hand-picked destination.

It does not. In Claude Managed Agents (beta, header `managed-agents-2026-04-01`), a file resource is the entry that mounts an uploaded file in the session's sandbox, and its path field is optional. Java and PHP call that field `mountPath`, C# and Go call it `MountPath`, and Python uses `mount_path`. When the field is omitted, the file lands at `/mnt/session/uploads/<file_id>`.

What needs fixing is the naming. An uploaded file should carry a descriptive name so that the agent can identify it. The archive can rename an export to something like `loan-records.csv` before uploading it through the Files API.